`traces.content_mode` is a read-only String in the Anthropic Terraform provider's `anthropic_beta_telemetry_destination` data source. It states what the spans exported to an OpenTelemetry destination contain. Two values are available: `"metadata_only"` and `"content"`. The destination it describes is an organization's OTLP/HTTP endpoint, and a workspace's spans go to every enabled destination that covers that workspace.